**Q: Our team wants to see leverage on every target profile. I believe the S&P Global IB/M&A tear sheet has a debt table. Is that so, and what if the company has no rating?**

That's so. S&P Global's tear-sheet skill (anthropics/financial-services) places a compact Capital Structure sub-table below the financial summary. It lists total debt, cash and equivalents, net debt, net debt / EBITDA and the S&P credit rating. Claude fills it from balance sheet data already retrieved. If the credit rating is unavailable, Claude omits that row. The skill calls this table standard in any banker's company profile, because total debt, the leverage ratio and the credit rating tell a buyer what the financing picture looks like.